The marketing-monday skill in Anthropic's Small Business plugin produces a weekly growth briefing, and its fifth step covers scheduling. It instructs Claude to offer to run the briefing every week and to make that offer a single time. When the owner says yes, Claude sets the schedule and confirms the day and time. If the owner declines or gives no answer, Claude moves on and does not raise the question again in that run. One of the skill's approval gates repeats the rule: "The cadence is set only on an explicit yes."